`OTEL_METRICS_INCLUDE_ACCOUNT_UUID` and `OTEL_METRICS_INCLUDE_SESSION_ID` are Claude Code environment variables that govern two identifiers on OpenTelemetry metrics and events. The first controls the account UUID attribute, and the second controls the session ID attribute. Both identifiers are included by default, so each variable works as an opt-out: giving it the value `false` drops its identifier from metric and event attributes.

```bash
export OTEL_METRICS_INCLUDE_ACCOUNT_UUID=false
export OTEL_METRICS_INCLUDE_SESSION_ID=false
claude
```